**Q: Finance wants to know what we get for the extra tokens at high effort on Claude. Could the honest answer be "nothing"?**

It could. In one measured Claude model family, single-run screens put the high effort notch below the low notch. The difference fell inside the measured noise band of about ±6, so it counts as a tie and not as proof that low effort is better. High effort still consumed 1.7× the tokens.

That result covers one family on single-run screens, and other workloads may gain from more effort. To answer finance, measure low and high effort on your own eval and compare the score gap with your noise band before crediting effort with any improvement.